Months ago, a marketing agency's administrator allowed chatting in Claude Desktop 3P but turned off longer tasks. Now staff can run tasks, and she can't find the switches she originally used.

The Enterprise Admin Console replaced them. The **Unified Claude** switch takes the place of **Chat**, **Advanced file analysis**, and the switch that set `coworkTabEnabled`, and the console no longer shows those. Until an organization saves the new switch, its earlier settings determine what members get in current versions of Claude Desktop. If Chat or tasks were on, members get Unified Claude, which combines chats and longer tasks, and tasks are included even if the `coworkTabEnabled` switch had been turned off.

To decide explicitly, she sets **Unified Claude** under **Allowed surfaces** at **Organization settings > Desktop 3P > Capabilities** and clicks **Save changes**. Turning it off turns off the Claude tab, with Code unaffected.